**Q: My manager wants our Anthropic account team involved before we onboard a customer's storage. Is that just ceremony?**

Your manager is right. During the beta, talk to your Anthropic account team before you attach a customer's bucket in Enterprise Frontier Safeguards (EFS) on Claude Platform, and also before you register that customer's key. There is a concrete reason: attaching the bucket can affect whether Transcripts and Safety Cases arrive in your organization's buckets. That includes the bucket your organization holds for itself, so the effect isn't limited to the customer you're setting up. Have that conversation before you use **Connect storage** in the Claude Console or call `POST /v1/organizations/external_storage`.